# Timeline of reporting and publication deadlines in a protocol drafted with the clinical-trial-protocol skill

Anthropic's clinical-trial-protocol skill, part of the life-sciences repository, places several time limits in Section 10 of the protocols it helps draft.

**Within 24 hours.** A major protocol deviation is reported to the sponsor immediately. Minor deviations also go to the sponsor, through routine reporting with data transmission, and the site keeps a deviation log.

**Typically within 5-10 days.** Major deviations are reported to the Institutional Review Board (IRB), following its requirements.

**Annually and at study completion.** Investigators complete a financial disclosure form and submit it to the sponsor, under 21 CFR Part 54 (Financial Disclosure by Clinical Investigators), which covers all investigators and sub-investigators. The sponsor holds the records and submits them to the FDA with the marketing application.

**Within 1 year of the primary completion date.** Results are posted on ClinicalTrials.gov per 42 CFR Part 11, if applicable. The posting covers participant flow, baseline characteristics, primary and secondary outcome measures, and adverse events.

**Within 12 months of study completion.** This is the target for the primary manuscript. Secondary manuscripts cover exploratory and subgroup analyses. The sponsor reviews a manuscript to ensure accuracy and protect confidential information, with 30-60 days given as an example review period, and it may request delays for patent filing or confidentiality.

**Typically 6-12 months after the primary manuscript is published.** Deidentified individual participant data (IPD) may become available to qualified researchers on reasonable request. The request goes to the sponsor, a data use agreement is required, and the purpose is a meta-analysis or secondary analysis with a specified research question.